**Q: A colleague told me that `bold` on a mod's `Text` is on its way out in Claude Code. True? And what else changed for styling?**

Your colleague is right. Claude Code 2.1.299 deprecated `bold` in favor of `weight`, so `weight` is the one to use in new mod code. That release added four options to a mod's `Text`: `size`, `weight`, `mono` and `tabular`. A mod's `Box` gained named spacing steps in the same version, running from `xs` to `xl`, which let you refer to spacing by name.